The cold-start-interview skill of the `ai-governance-legal` plugin, in Anthropic's claude-for-legal repository, writes the team's practice profile. It draws on the user's interview answers plus the team's seed documents and saves the result to this file:

```
~/.claude/plugins/config/claude-for-legal/ai-governance-legal/CLAUDE.md
```

The configuration stored at that path survives plugin updates.